Fallback to Claude Opus 4.8 is the mechanism for re-routing requests that Claude Fable 5 declines. It comes in two forms, server-side fallback and client-side fallback, and a developer configures one of them. Once fallback is configured, a request turned down by Claude Fable 5 is passed on to Claude Opus 4.8 automatically.